**The check run says "include line(s) in the root REVIEW.md were skipped on this review". Was the whole file thrown out?**

It wasn't. That message on the **Claude Code Review** check run means Claude Code's Code Review applied your root `REVIEW.md`, the repository's top-level review instructions. What didn't apply were the files named by the skipped include lines, which are lines in the root file that pull in other files.

So rules written directly in the root `REVIEW.md` were in effect for this review, while rules living in those named files were not. Check each skipped line against the requirements for including other files in `REVIEW.md` and, if the line names a skill, against the requirements for including a skill file.